After letting the SDK execute her inventory-lookup tool automatically, a developer of a warehouse chat app deleted her own listening code. Now the chat window stays blank, and calls that need approval wait unanswered.

The session tool runner in the Claude Managed Agents TypeScript SDK, `client.beta.sessions.events.toolRunner`, runs allowed custom tool calls and sends their results. It does not send tool confirmations or show the agent's messages, so it must run beside her own event loop. That loop sends the `user.message`, displays `agent.message` text, and extends its `ask` branch to custom tools:

```typescript
switch (event.type) {
  case "agent.custom_tool_use":
  case "agent.tool_use":
  case "agent.mcp_tool_use":
    if (event.evaluated_permission === "ask") {
      await client.beta.sessions.events.send(session.id, {
        events: [{
          type: "user.tool_confirmation",
          tool_use_id: event.id,
          result: (await approve(event)) ? "allow" : "deny",
        }],
      });
    }
    break;
}
```

She writes `approve()` herself and leaves running the tool to the runner.